**`expired` versus `canceled` in batch output**

`expired` labels a request in a Claude Message Batch that had not been sent to the model when the batch hit its 24-hour expiration. `canceled` labels a request that had not been sent to the model when the user canceled the batch. The two types differ in cause, a time limit in one case and a user action in the other, and the Message Batches API bills neither of them.